**A page title contains `"` and `\`. Who escapes those, me or the API? Same question for download info.**

The API does. In Claude's browser use tool (`browser_toolset_20260801`), double quotes and backslashes in a tab's `title` are escaped when the API renders your `browser_state` block into text. Escaping the title yourself beforehand means Claude sees it escaped twice. A download entry's `url`, `path`, and `error` are quoted and escaped by the API in the same manner as titles.

Escaping doesn't make the content trustworthy. Titles and those download fields all become text Claude reads, so treat them as untrusted; shortening or discarding a suspicious title remains worthwhile. Tab URLs are the exception to API escaping: they're rendered verbatim, so sanitize them yourself.